**Endpoints for `gateway_api_format: bedrock`**

`gateway_api_format: bedrock` configures the Claude for M365 Office add-ins to use an LLM gateway as a native Amazon Bedrock `InvokeModel` pass-through. The gateway must expose two endpoints:

```
POST /model/{model-id}/invoke
POST /model/{model-id}/invoke-with-response-stream
```

The first sends a message and receives a complete response, and the second sends a message and receives a streaming response. With this format, `gateway_url` must point at the pass-through prefix, for example `https://litellm.example.com/bedrock`.